**Rate limits set by Anthropic or by Google Cloud**

Using a Google Cloud project doesn't by itself mean that Google Cloud manages your Claude rate limits. Limits managed by Anthropic apply when the project uses Claude Models on Google Cloud (Anthropic managed). Limits managed by Google Cloud apply when it uses Claude through Agent Platform, the offering called Claude Models on Google Cloud (Google managed).